`axt-verify` includes evidence in its output when the history of the Access Transparency transparency log (beta) turns out to be inconsistent, and exits with status `1`. For a log that shrank, or one that cannot prove it extends the checkpoint you saved, the output holds both checkpoints plus the proof, so the evidence stands on its own. For two signed checkpoints that share a tree size yet differ in root hash, the output holds both checkpoints. Keep that output and the state file, and report it to Anthropic as a security finding.